An engineer at a game studio is writing a weekly digest that names the colleague who signed off on each security control. In her test run, every signer is blank.

In the Claude Compliance API's security posture results (`GET /v1/compliance/organizations/{organization_id}/security_posture`), the signer is the `attested_by` field inside a control's `attestation`:

```json
"attested_by": {
  "type": "user_actor",
  "user_id": "user_01WxYzAbCdEfGhJkMnPqRsTu"
}
```

`type` is always `user_actor`, and `user_id` begins with `user_`. The whole object is `null` in three situations: the Compliance Access Key holds neither `read:compliance_user_data` nor `read:org_audit`, the person's account has been deleted or is being deleted, or the endpoint does not return who attested for that organization.

She should check her key's scopes first. A key with only `read:compliance_org_data` can call the endpoint but gets no signers. Even with the right scope, the digest still needs a fallback for a `null` signer.